Luis, a listing agent, has two kinds of work in mind. Today he wants one note added to one contact after a phone call. He also wants new leads texted within minutes of arriving, without having to ask each time. He assumes that he will need one tool for the single request and another for the repeated one.

The Zapier for Real Estate plugin in the Claude marketplace covers both ways of working. According to its listing, its tasks can be run "once from a chat or as an automation." Luis can ask for the note in a chat, where it is done that one time, and he can run the texting of new leads as an automation. Adding notes and texting new leads within minutes are both among the plugin's listed tasks.